**What fixed test scripts cannot show**

A tutoring agent on the Claude API is tested with user messages written in advance. The developer trims its explanations, and every scripted follow-up arrives unchanged, because the script never reads the replies. A real student who saw the trimmed explanation might have asked something else next. Since shorter replies alter what the user sees, and so can alter later turns, the right test for reply shortening in a multi-turn agent is an eval whose user turns respond to what the agent said.